**Transcript format for eval hill-climbing traces? My Claude app uses tools.**

Write each transcript to `traces/<id>_rep<k>.json`, where `<id>` is the case id and `<k>` is the rep (repeated run) number, for example `traces/case_17_rep0.json`. The file contains the conversation verbatim, as a JSON list of turns shaped like this:

```
{role, content, thinking?, name?}
```

`role` and `content` appear on every turn, while `thinking` and `name` are optional. Five roles are allowed: `system`, `user`, `assistant`, `tool_call` and `tool_result`. The last two cover your tool activity, which gets recorded as turns in the same list. The report generator reads these files directly, so match the names exactly.